**Q: Is there a dedicated "refused" event I should subscribe to in Claude Managed Agents? I assumed refusals would get their own notification.**

Watch `session.status_idle`. Claude Managed Agents reports a refused turn through that event, because a refusal ends the turn and leaves the session idle. Your refusal handling therefore belongs in the code that processes idle events.

An idle event alone doesn't tell you that a refusal happened, so inspect its stop information. The turn counts as refused when `stop_reason.type` or `stop_details.type` equals `refusal`, and `stop_details` is `null` on turns that weren't refused. One caution applies to sessions with async tools: later `session.status_idle` events can report the same refusal again.